To see what landed after an email campaign goes out, a marketer working in Claude can ask about four measures: delivery, opens, clicks and bounces. The strongest signals among those results become the brief for the following email, and Claude is the one that turns them into that brief. This reporting step is part of the Migma plugin.